An hour after a robotics lab relabeled a Claude project from one research program to another, the developer who maintains the lab's usage chart saw fresh activity still counted under the old program. A slice appeared with no program at all. The developer began writing a patch to reassign those rows by hand.

The patch probably isn't needed. The label is a project tag, a tag key with a value, which the Claude Admin API manages in beta (header `ce-project-tags-2026-10-09`). Reports can take some hours to pick up a tag change. In the meantime, usage that came after the change can appear under the earlier value or under none. Reports usually fix this within 1 or 2 days.

To confirm the change itself, the developer can call `GET /projects/{claude_project_id}/tags` under `https://api.anthropic.com/v1/organizations/apps`. The chart can mark the latest two days as provisional.